# How to connect a Zoom Team Chat bot to Zoom Marketplace and try it

The Zoom plugin is a partner-built plugin in Anthropic's knowledge-work-plugins repository. Its team-chat skill includes a chatbot setup example, an Express server that receives Zoom's events at `/webhook`. These steps follow that example and assume the server is running on port 4000 and exposed by `ngrok http 4000`, which gives the local server an HTTPS address such as `https://abc123.ngrok.io`.

**Register the endpoint**

1. Open your app in Zoom Marketplace.
2. Go to **Features** → **Team Chat Subscription**.
3. Enter the server's public HTTPS address plus `/webhook` as the **Bot Endpoint URL**. For local testing this is the ngrok address, such as `https://abc123.ngrok.io/webhook`.
4. Enter a **Slash Command**, the word users type to address the bot. The example uses `/mybot`.
5. Click **Save**.

Saving causes Zoom to send an `endpoint.url_validation` request to the endpoint. A green checkmark appears if the validation succeeds.

**Install the bot**

1. Open the **Local Test** page in Zoom Marketplace.
2. Click **Add App Now**, then **Allow**.
3. Open Zoom Team Chat.
4. Type `/mybot help` in any channel. The bot should answer with its help message.

**Run the four checks**

The example's testing checklist covers four behaviors of the sample bot:

- `/mybot help` shows the help message.
- `/mybot ping` responds with "Pong! 🏓".
- `/mybot demo` shows buttons.
- Clicking one of those buttons sends a confirmation message.